An editor at a fantasy-football newsletter wants to read why Claude ranked one player above another. The developer turned reasoning on and saves it to a notes column, yet after a move to Claude Opus 4.7 that column holds only empty strings.

This is the default in the Claude API. The `thinking` parameter has a `display` field that controls whether thinking text is returned, and it defaults to omitted on Opus 4.7+, Sonnet 5+, Fable 5/5.1/5.2 and Mythos 5/5.1/5.2. On those models the thinking text is empty until the request opts in. In the Anthropic Python SDK, the argument to pass to `client.messages.stream(...)` is:

```python
thinking={"type": "adaptive", "display": "summarized"}
```

The text then arrives in `event.delta.thinking` on deltas of type `thinking_delta`. If the newsletter later uses Claude Opus 5.6 or Claude Sonnet 5.6, each summary arrives only when its thinking block finishes.